Restricting which pods may talk to each other is done with a NetworkPolicy, here letting `app: frontend` pods send ingress traffic to `app: api` pods:

```yaml
apiVersion: networking.k8s.io/v1
kind: NetworkPolicy
metadata:
  name: api-allow
spec:
  podSelector:
    matchLabels:
      app: api
  ingress:
    - from:
      - podSelector:
          matchLabels:
            app: frontend
```

Securing the pod itself means a non-root user, a read-only root filesystem and no unnecessary capabilities:

```yaml
securityContext:
  runAsNonRoot: true
  runAsUser: 1000
  readOnlyRootFilesystem: true
  capabilities:
    drop:
      - ALL
```

Both samples illustrate the security practices of Kubernetes Operations, the example skill in the enterprise-devops sample plugin from plugin-dev in anthropics/claude-plugins-official.